**Reference card: fitting the Anthropic SDK into an application that is already instrumented**

An application with existing OpenTelemetry instrumentation may need to redirect or trim what the Anthropic SDK does. Three options cover the common overlaps.

**Send SDK spans to a particular tracer provider.** A tracer provider creates spans and passes them to an exporter. The SDK defaults to the one the application registered, and this option picks another.

- Python and Ruby: `tracer_provider`
- TypeScript, Java, PHP: `tracerProvider`
- C#: `AddSource("com.anthropic.sdk.csharp*")`
- Go: `option.WithTracerProvider()`
- Rust: `OpenTelemetry::tracer_provider()`

**Keep the spans but drop the headers.** With `propagation` on, which is the default, requests carry trace context and baggage headers. If HTTP client instrumentation sends those already, turn it off. Spans continue to be emitted.

- Option name: `propagation`
- Go: `option.WithOpenTelemetryPropagation()`
- Rust: `OpenTelemetry::propagation()`
- Environment: `ANTHROPIC_OPEN_TELEMETRY_PROPAGATION=false`
- C#: not available; every other SDK has it.

**Stop a client's spans.** Spans are on unless disabled. Turn them off for one client when, for instance, another library is tracing the SDK already.

- Python: `Anthropic(open_telemetry=False)`
- TypeScript, Java, PHP: the `openTelemetry` option
- C#: the `OpenTelemetry` option
- Go: `option.WithoutOpenTelemetry()`
- Rust: `.open_telemetry(false)`
- Environment: `ANTHROPIC_OPEN_TELEMETRY=false`

Go has a separate function for disabling spans, and its name begins with `Without`, unlike the `With` functions that set the other two options.